**Decision guide: choosing drill-me or explain-to-me in the law-student plugin**

Anthropic's law-student plugin (part of the claude-for-legal repository) asks you to pick a default learning style during setup. The choice comes in Part 2 of `/law-student:cold-start-interview`, titled "How you learn," which takes about two minutes and which the skill labels the key question. It is put this way: "Some people learn by being asked hard questions and pushed back on. Some people learn by having it explained clearly first, then testing themselves. Which one are you?"

**Pick drill-me if you learn by being challenged.** In this mode the skill has Claude ask a question, hear your answer and push back. The answer is withheld so that you find it yourself. The skill describes the approach as "Socratic, but I'm on your side."

**Pick explain-to-me if you want scaffolding first.** Here the skill has Claude explain the material clearly and then ask questions to check your understanding, with less pressure.

**What the choice affects.** Three skills take their cue from it: `/law-student:socratic-drill`, `/law-student:irac-practice` and `/law-student:cold-call-prep`. You can override the default in any session.

**What it leaves to the next question.** Style governs how you are taught, while Part 3 (about one minute) shapes where your time goes. It asks what comes easy, what's hard and what you keep not studying, and the skill treats that last subject as the thing to drill. Those answers feed `/law-student:study-plan` and `/law-student:bar-prep-questions`, which give weak and avoided subjects more scheduled time and more drill sessions than strong ones.